A backend developer at a news archive wrote a parser that treats the Claude API's listing of Message Batches as a bare array. It crashes on the first loop, because the reply is an object.

The List Message Batches endpoint (`GET /v1/messages/batches`, beta API reference) returns four fields:

- `data`: an array of `BetaMessageBatch` objects, one per batch.
- `first_id`: a string or null, the first ID in `data`.
- `last_id`: a string or null, the last ID in `data`.
- `has_more`: a boolean that indicates whether more results exist in the requested page direction.

The fix is to iterate over `data` and treat the other three fields as pagination information. Because `first_id` and `last_id` can each be null, her types should mark both as nullable instead of assuming that a string is always present.